After a kickoff call for a new mobile app, project manager Aisha has a page of notes: who owns which piece, when each is due, and which steps cannot start until others finish. Typing it all into the agency's planning tool would take her most of an hour. Her agency uses Productive, and the Productive connector for Claude covers project management. It can create and update projects, tasks and subtasks, including assignees, due dates, statuses and dependencies. Aisha can paste her notes into a Claude chat and ask it to set up the project with its tasks, assign each one, add the due dates, and mark the testing task as dependent on the build. Later changes, such as moving a task's status, go through the same connector.